Olumide runs a recipe-planning agent on Amazon Bedrock and wants to point it at Claude Sonnet 5.5. He has been hunting for a separate setting that picks the geography in which the model runs.

In the beta Update Agent endpoint of Claude Managed Agents on Amazon Bedrock (`POST /anthropic/v1/agents/{agent_id}`), the `model` value carries that choice. Amazon Bedrock takes an inference profile ID, such as `us.anthropic.claude-sonnet-5-5`, and the prefix of the ID, such as `us.`, `eu.` or `global.`, decides where the model runs. The ID can be sent as a plain string:

```json
{"model": "us.anthropic.claude-sonnet-5-5"}
```

It can also be sent as `id` inside an object:

```json
{"model": {"id": "us.anthropic.claude-sonnet-5-5"}}
```

Either form fully replaces the agent's model setting. An ID without a geography prefix is refused with a 400 error.